**Working with a task handle after a tool call**

Once a Model Context Protocol server has answered `tools/call` with a task handle, the client needs requests that act on that task. Two of them, `tasks/get` and `tasks/update`, cover the polling lifecycle, and a third, `tasks/cancel`, is the cancellation method. These three make up the method set introduced by the MCP Tasks extension in SEP-2663, a proposal created on 2026-04-27 and now preserved as a historical record that omits protocol changes made after finalization.